**Why denying WebFetch is not enough**

A shell command can still reach the network after WebFetch has been denied, because that deny works at the tool level. Stopping the traffic requires an allowlist of domains enforced by the operating system, such as `"network": { "allowedDomains": ["git.internal.example.com", "registry.npmjs.org"] }`. Two more keys turn that protection into a gate: `"failIfUnavailable": true` keeps Claude Code from starting if the sandbox can't initialize, and `"allowUnsandboxedCommands": false` rules out rerunning a failed sandboxed command outside it. All three keys belong to Claude Code's `sandbox` block, as Anthropic's "The AI-native SDLC playbook" explains it.